**Checking eligibility before building an inventory tool**

Lena, a freelance developer, is asked by three clients to build a dashboard of the remote MCP servers their staff use through Claude. One client is a Claude Enterprise organization, one uses only Claude Platform (Claude Console), and one is a Claude Enterprise organization with HIPAA readiness enabled.

The matching tool is the Connectors API, whose `GET /v1/organizations/connectors` endpoint lists Connectors, the remote MCP servers an organization has added for its members. Lena can build it for the first client alone. The Connectors API is available to Claude Enterprise organizations only. It is not available to Claude Platform (Claude Console) organizations, which rules out the second client, and it is not available to organizations with HIPAA readiness enabled, which rules out the third. The API is also in beta, so every request must carry the header `anthropic-beta: ce-connectors-2026-09-16`.